When a Zoom Phone app maintains block rules for inbound calls at the level of the whole account, each step has its own granular OAuth scope: `phone:write:inbound_block_rule` to add a rule, `phone:update:inbound_block_rule` to update one, `phone:delete:inbound_block_rule` to delete one, and `phone:read:list_inbound_block_rules` to list them. No unsuffixed form is listed for any of the four, so each ends in `:admin` or `:master`. The partner-built Zoom plugin in anthropics/knowledge-work-plugins files them under Zoom Phone's Inbound Blocked List APIs.